**Q: I'm new to Zoom development and was asked to get meeting quality monitoring running. What are the steps for QSS?**

There are three steps for Zoom QSS (Quality of Service Subscription), as laid out in the QSS monitoring use case of the partner-built Zoom plugin for Claude.

1. Enable QSS by contacting Zoom sales to add it to your account.
2. Configure webhooks by subscribing to QSS events in your app's Event Subscriptions.
3. Handle the events at your webhook endpoint, which is the route where QSS events arrive.

For the third step, the plugin's JavaScript example picks out events whose names begin with `qss.` and forwards their metrics to a monitoring dashboard.